**Do I need a new Slack thread after adding a domain?**

*A colleague told me that any access change in Claude Tag means starting over in a new thread. Is that true for domain entries?*

Only partly. When you save a new domain entry, Agent Proxy (the proxy that handles requests from Claude's sandbox) picks it up within about a minute, and that holds for threads already in progress as well as new ones. Wait briefly and retry where you are.

Your colleague's advice fits a different case. If the bundle itself was added to the channel after the thread began, it isn't guaranteed to reach that thread. To use that bundle's entries, open a fresh thread.